# Decision Guide: Structural Choices When Using the dcf-model Skill

The `dcf-model` skill in Anthropic's `anthropics/financial-services` repository guides Claude through building a Discounted Cash Flow (DCF) valuation in Excel. Four structural questions come up, and the skill answers each.

**Which tool should write the workbook?** When Claude runs inside Excel as an Office Add-in, the answer is Office JS, not Python/openpyxl. Formulas are set with `range.formulas = [["=D19*(1+$B$8)"]]`, styling with `range.format.*`, and derived cells never receive `.values`. Excel calculates natively, so no recalculation step follows. When the job is a standalone .xlsx file without a live Excel session, the answer is Python/openpyxl, with `recalc.py` run before delivery.

**What gets written first?** Formulas come last. All section row positions are defined up front, then headers and labels are written, then dividers and blank rows. Formulas use those locked positions and are tested immediately.

**How is a merged header created in Office JS?** This order fails:

```js
const hdr = ws.getRange("A7:H7");
hdr.merge();
hdr.values = [["MARKET DATA & KEY INPUTS"]];
```

It throws `InvalidArgument: The number of rows or columns in the input array doesn't match the size or dimensions of the range`, since Office JS still sees a 1×8 range and is handed a 1×1 array. The remedy is to run `ws.getRange("A7").values = [["MARKET DATA & KEY INPUTS"]]` on the single top-left cell, and only then merge and format `A7:H7`. The same applies to every merged section header, including those of the scenario blocks.

**How are scenarios arranged?** Bear, Base and Bull each get their own block, with assumptions laid out horizontally by projection year. The formula `=IF($B$6=1,[Bear cell],IF($B$6=2,[Base cell],[Bull cell]))` returns the Bear value when `$B$6` is 1, the Base value when it is 2, and the Bull value otherwise. Claude is told to verify that these references hit the right block.